**A coworker's task tracker on our Claude Explore page is close to what my team needs, but we use different stages and approvals. Am I right that I can get my own copy and change that?**

Yes. On the Explore page in Claude, choose "Make your own" on your coworker's artifact, the term for something made by describing it to Claude. That gives you a private copy. You then tell Claude what should be different, such as your team's stages or approvals. A task tracker is the example Anthropic used when it announced Explore on December 9, 2026: one team uses it as is, while another adapts a copy. If you like that coworker's work, you can also see what else they have shared.